**`replayed` on stream events (Anthropic Ruby SDK, beta)**

`replayed` flags events that repeat earlier output. It matters in `client.beta.messages.stream` of the Anthropic Ruby SDK when `resumption` is enabled with the `resumption-2026-10-08` beta. If a response stopped in the middle of a block and you resume the turn, the new response repeats that block's output, and the events for the repeat have `replayed` set to `true`. `stream.text`, the iterator over text deltas, skips those events.

```ruby
event.replayed  # true for an event of the repeated output
```